A wedding seating planner cycles through canned lines such as "Separating the exes…" and "Counting chairs…" while Claude works out a table plan. The developer wrote them to cover the quiet interval before Claude's explanation appears, but they have no connection to the request being processed.

The planner calls the Claude API with `claude-opus-5-6` and `thinking={"type": "adaptive", "display": "summarized"}`, which streams a summary of Claude's thinking before the answer. On Claude Opus 5.6 and Claude Sonnet 5.6, the summary arrives only after the reasoning ends, which is what creates the quiet interval.

Thinking titles are the Claude Platform feature to use for showing status during that pause, so they fit where the canned lines are now. The summary remains useful for its own purpose: once it arrives in `thinking_delta` events, couples can read how the seating was decided, and the plan itself follows in `text_delta` events.